A team deciding where its Claude Managed Agents definitions should live is advised to keep agents and environments in files under version control. Application code then has a narrower job, the data plane: it runs sessions that reference an agent ID stored earlier. Creating and updating agents and environments, the control plane, falls to the CLI. In-code creation through the TypeScript SDK is the route only when resources have to be provisioned programmatically. The command that syncs the files is `ant apply`.